**Two blanks to fill, one answer**

A developer building a museum audio guide signs raw HTTP calls to Claude Platform on AWS with SigV4, the AWS request-signing scheme. Her signer asks which service it is signing for, and her draft IAM policy needs a prefix for each permission. She expects two different values.

One string fills both blanks. On Claude Platform on AWS, `aws-external-anthropic` serves as the SigV4 service name and also as the IAM action namespace. Each action is written as that namespace, a colon and the action name, following `aws-external-anthropic:<Action>`:

```json
{
  "Effect": "Allow",
  "Action": ["aws-external-anthropic:CreateInference"],
  "Resource": "arn:aws:aws-external-anthropic:*:*:workspace/*"
}
```

This statement is only part of a working policy. The caller also needs `sts:GetWebIdentityToken` and `sts:TagGetWebIdentityToken`, which belong to AWS STS and keep their `sts:` prefix.